**Why a project document's creator can come back as null**

Creator information is not always available in Claude API compliance metadata. If the person who made a project document has had their account deleted, or no longer belongs to an organization the key may read, `GET /v1/compliance/apps/projects/documents/{document_id}/metadata` returns null in place of their details. Otherwise it returns an object holding the creator's tagged `id` and `email_address`. Callers should handle both forms of this field, which is named `user`.